Subagents in Claude Code resume differently as of version 2.1.327. A subagent resumed by a message from a sibling subagent follows the session's permission settings, which means it may now ask for permission, or be refused where nobody can answer. Separately, a subagent launched without a model stays on the model it started on when it is resumed, and this holds even after `/model` has been used.